**Q: Added my translator to the Agent SDK workshop's shared library. How do I get the main agent to actually use it?**

Enable it in the breakout you're running. In Anthropic's Agent SDK workshop (anthropics/agent-sdk-workshop, Python), you do this in any breakout's `config.py`, where the `SUBAGENTS` list names the sub-agents to turn on. Put your sub-agent's name there, matching its key in the library's `SUBAGENT_CATALOG` dict:

```python
SUBAGENTS = ["researcher", "translator"]
```

Then re-run the breakout. From that point, "translator" is one of the options available to the main agent when it calls the `Task` tool. The sub-agent's `description` field is what tells the main agent when to delegate to it.